Checking that a quote's bill of materials (the hardware and software listed in the configuration) matches the customer's request and has correct vendor pricing is done by validation built into the Claude quoting automations at World Wide Technology (WWT). In Anthropic's case study, WWT VP Greg Schloemann said: "With our initial launch, we're automating routine quotes, which frees our advisors to focus on the complex, high-value work that needs a human touch, and to spend more time supporting our sellers and customers."